Some use cases do not allow pinning every Claude Tag agent's exact subject, and a gateway in that position should still confirm, at the least, that a token belongs to its own organization. One way is to verify `iss` alongside `tenant`, the claim carrying the organization ID, but Anthropic's sample in anthropics/claude-tag-wif-gateway-sample leaves that check unimplemented. The way the sample does support is requiring the organization's prefix on the `sub` claim, which an operator opts into with an `organization_principals` entry.